**First exchange works, second one fails**

Suppose a workload on Claude Platform exchanges its identity provider's JWT successfully, then sends that identical JWT again during a retry, or during a refresh that picks up an unrotated token. If the JWT includes a `jti` claim, Workload Identity Federation refuses the repeat, since such an assertion is good for one exchange only. The workload needs a newly minted JWT each time it exchanges. In the Claude Console, the authentication history labels these attempts `jti_reused`.